**Questions developers ask about auditing before a Claude cost search**

*My team is moving a Claude app to a current model to save money, and we have an eval. What runs first: model comparisons or cleanup?*

Cleanup. Audit the existing prompt and request config before searching over model and effort. Dated prompt text and legacy request parameters contaminate each comparison made while they are present. The audit costs little, happens a single time, and removes noise from all later runs, so finish it before taking any measurement you intend to keep.

*What does the audit cover?*

Two things. One is the prompt, which goes through the `prompt-audit` procedure. The other is the request itself: its parameters are checked against the current Claude API surface.

*Won't a newer model simply cope with an old prompt?*

Do not count on it. Newer Claude models take legacy scaffolding, meaning instructions written to prop up an older model, more literally than their predecessors did. A swap evaluated under that prompt can put the models in the wrong order, and it can even raise cost.

*How much does an audit recover?*

That depends on how dated the prompt is. One measured migration had two arms. The harder arm used a heavily dated, extended prompt: upgrading the model alone moved accuracy barely at all, while auditing that same prompt recovered more than ten times the gap. The milder arm contained only lightly planted cruft and measured a gap of about 2×. Treat these figures as the shape to expect, and re-measure on your own eval.